An idle session in one product and a final stop reason in another can mean the same thing: a safety classifier stopped Claude's response. A backend that runs agents through Managed Agents (beta, on the Claude API and Claude Platform on AWS) sees the turn end and the session go idle, and it must look for `"refusal"` in `stop_reason.type` or `stop_details.type`. A backend that streams from the Messages API sees `stop_reason` `"refusal"`, with `stop_details` on `message_delta`. These are the two product-specific forms of a streaming refusal.